**Q: What states can an incident be in with Anthropic's On-Call Kit, and who moves it between them?**

A: The On-Call Kit (GitHub repository anthropics/oncall-kit) puts Claude in a team's Slack incident channel, and it tracks open incidents through four states: active, stale, mitigated and resolved. A human declares an incident, which makes it active. When a human ships a fix, it becomes mitigated, and Claude watches the metrics land. If the symptom comes back, a mitigated incident returns to active. Resolved can be reached from three states: a human confirms that a mitigated incident is done, or a human closes an active or stale one. Only a human marks anything resolved.